"Do not think. Answer immediately." A developer added that line to the prompt of a sports trivia service after spotting stray `<thinking>` tags in answers, and the tags keep appearing. The service calls Claude Opus 5 with `thinking: {"type": "disabled"}`, and his team has decided that this setting stays.

That line works against him. With thinking off, Claude Opus 5 can include `<thinking>` and other internal tags in its text, and instructions telling the model not to think raise the likelihood. When thinking has to remain off, he should delete every such instruction from the prompt.

The advice carries over to Claude Sonnet 5.5, where thinking is turned off with `{"type": "between_tools"}`. If his team relaxes its decision, the first-choice fix on the Claude API is adaptive thinking at a lower effort level.